# Pre-upload checklist: macOS and Linux configuration files for Claude Desktop on Claude for Government

Use this list as a last pass before a Claude Desktop configuration file goes out to agency devices that connect to Claude for Government.

## macOS `.mobileconfig`

- [ ] **Treat the export as a draft.** The **Export** menu in Claude Desktop's configuration window produces a starting `.mobileconfig`, which still needs inspection before upload.
- [ ] **The three connection keys are present:** `bootstrapUrl`, `disableDeploymentModeChooser`, and `deploymentMode`.
- [ ] **`PayloadScope` reads `System`.** An exported file that says `User` must be edited.
- [ ] **Nothing is stranded in a user-level profile.** Where an earlier deployment used one, all of its keys have been copied into the computer-level (machine) profile. For Macs carrying both, the deadline is the next app update, as newer Claude Desktop versions no longer read the user-level profile.

## Linux `/etc/claude-desktop/managed-settings.json`

- [ ] **It is a regular file.** A symlink at this path is not allowed, so deploy the JSON itself.
- [ ] **Root owns the file and its directory.**
- [ ] **Neither is group-writable or world-writable.** The rule covers the directory as well as the file.

## Both platforms

- [ ] **No connection labels.** `deploymentDisplayName` and `deploymentDisplaySubtitle` name the connection in the app's window, but with Claude for Government they are discarded as soon as the app downloads the signed-in user's configuration. Delete them if they appear.
- [ ] **The address is complete.** `bootstrapUrl` has the form `https://<claude-for-government-host>/gateway-api/user/bootstrap`, with the host exactly as provided to the agency.